**Getting a question back when the city is unknown**

An application would often prefer "Which location?" to a tool call built on a guess. When a prompt sent through the Claude API doesn't fill every required parameter of a tool, the model family much more likely to notice the gap and ask is Claude Opus (for example, Claude Opus 5.6), while Claude Sonnet might infer a value. No guarantee comes with this, and more ambiguous prompts or less capable models make the behavior less dependable.